Saving an agent fails in self-hosted Claude Managed Agents if the agent references a Model Context Protocol (MCP) server on a host you haven't yet put on the allowlist, the set of MCP hosts that the server may connect to. The failure appears at save time as a `400` error, and its message reads:

```
MCP server URL host "{host}" is not allowed
```